Someone who wants to hand off a whole multi-step job, such as synthesizing research or organizing a set of files, may not want to steer a conversation prompt by prompt or open a terminal. The need is to state the desired result, walk away, and collect the completed work later. Anthropic's product for this is Claude Cowork, which applies the agentic architecture behind Claude Code to knowledge work other than programming. It requires a paid plan: Pro, Max, Ultra, Team or Enterprise.